**Post-incident review: a report-writing job that overran its estimate**

*Background.* A nightly job writes long reports on the Claude API with Resumable Messages (beta header `resumption-2026-10-08`) and prompt caching. Its code sends a resuming request, which continues the turn, after every pause.

*The faulty assumption.* The estimate treated a turn as one prompt plus `max_tokens` of output. The parameter `max_tokens` restricts a single request, as do `server_timeout_minutes` and a server tool's `max_uses`. The loop had no ceiling for the turn as a whole.

*Costs the estimate omitted.*

1. **Earlier output returns as input.** Each resuming request is billed for the prior output that the model sees. The block left unfinished at the pause, the incomplete block, is counted in `input_tokens`.
2. **The cache may be gone.** Complete blocks up to a cache breakpoint are charged as cache writes or cache reads. The job used a 5-minute cache, which can expire during a long response. When it does, the next resuming request writes the prompt to the cache again.
3. **The prompt keeps growing.** Accumulated output can leave the most recent cache write outside the lookback window of prompt caching, which causes another write. On some models, the larger prompt can also trigger long context pricing.

*Actions.* The job now adds up `usage` from every request of the turn and stops resuming once the sum reaches a limit that the team sets per report. The estimate was rebuilt request by request, with input that grows at each step and an allowance for repeated cache writes.